**Worked example: three calls from an agent that uses MCP connector tools**

An agent sends requests to the beta Messages API (`POST /v1/messages`), each supplying `diagnostics` with `previous_message_id` referencing the prior call. The response field `diagnostics.cache_miss_reason` explains why the prompt cache could not fully reuse that call's prefix.

**Call 1: rewritten history.** The agent shortens its first `user` message before adding a new turn, and leaves `model`, `system` and `tools` alone. The reason is `BetaCacheMissMessagesChanged`, which applies when `messages` differ in an earlier entry instead of only having entries appended.

**Call 2: a new `tool_choice`.** This time the agent only appends, but it switches to a `tool_choice` that forces tool use:

```json
{"diagnostics": {"cache_miss_reason": {"type": "unavailable"}}}
```

The request was processed normally, and the API simply can't give a diagnosis. This reason includes requests where `model`, `system` and `tools` match while another prompt-affecting parameter differs. A change to `thinking` would fall under it as well.

**Call 3: a refusal.** With the forced `tool_choice` still in place, the model refuses after MCP connector tools have executed. The `stop_details` object contains a `fallback_credit_token`, which refunds the cache-miss cost of retrying on the fallback model, and `fallback_has_prefill_claim` is `false`. That value directs the agent to resend the original body unchanged with the token attached. Retrying with an appended `assistant` message is not offered when there is no continuable partial content, or when the request uses `output_format` or a forced `tool_choice`.

The exact-body retry returns a 400 saying the token must be redeemed by continuing the partial response. This is the known exception: for such a request, refused after server tools had executed, the token may not be redeemable in either form. The agent discards the token and retries without it.